**Remove, delete, or report? Choosing an action for a Claude-made Android widget**

Home screen widgets that Claude makes in Claude for Android (beta, on the Pro, Max, and Ultra plans) have three separate actions for a widget you have a problem with. Deleting and reporting start on the widget's page, which you open by tapping the widget outside its buttons or tapping it in Artifacts.

**Remove it when you only want the screen space.** Drag the widget to Remove on your home screen. The widget still exists afterward. If it has a scheduled task, the recurring run that supplies content such as a morning digest, that task continues.

**Delete it when you are finished with it for good.** On the widget's page, tap the menu at the top, then "Delete widget." The artifact goes with it, as do the copies on your other devices. The scheduled task usually goes too, together with its past runs and their chats. There is no undo.

**Delete the task separately if you deleted the artifact elsewhere.** When the artifact was deleted somewhere other than through "Delete widget," go to Scheduled and delete the widget's task there as well.

**Report it when the content is the problem.** On the widget's page, tap the menu at the top and choose "Report content."

Deletion doesn't reach requests that the widget has already sent to Claude. Those requests, including the safety checks Claude can run on what a widget sends out, are kept under Anthropic's data retention practices after the widget is gone.